SEP-932, titled "Model Context Protocol Governance", is a Specification Enhancement Proposal (SEP) of the Process type for the Model Context Protocol (MCP). David Soria Parra authored it, it was created on 2025-07-08, it has no sponsor, and its pull request is #931. Its status is Final, and it is preserved as a historical record of the design as accepted. Changes made to the protocol after finalization do not appear in SEP-932, so the current MCP specification and its changelog are the authoritative place for requirements.